`claude_tag_daily_active_user_count`, `claude_tag_weekly_active_user_count` and `claude_tag_monthly_active_user_count` are optional fields in each per-day entry returned by the Claude API's Get Activity Summaries endpoint (`GET /v1/organizations/analytics/summaries`). Each one counts Slack users active in Claude Tag. The daily field covers the requested day, the weekly field covers a 7-day rolling window, and the monthly field covers a 28-day rolling window. Deployments that do not offer Claude Tag reporting omit all three. The endpoint is available to organizations on a Claude Enterprise plan and requires an API key with the `read:analytics` scope.